**I do contract reviews. My understanding is that the Etherscan connector lets Claude see a contract's code and who deployed it. Correct?**

That's right, with one condition: the source code it reads is verified smart-contract source code. Through the Etherscan connector, Claude can read verified source and ABIs (the application binary interface that describes a contract's functions), and it can find a contract's creator and its creation transaction. Three tools handle these tasks: `get_contract_source` for the source code, `get_contract_abi` for the ABI and `get_contract_creation` for the creator and creation transaction. Like every tool in the connector, according to its listing, they only retrieve public data.